Replies in a self-hosted Claude Managed Agents session can run out of room partway through a tool call, and that ends the turn. The remedy is to break the request up so that the agent handles it in smaller parts. You can recognize this case by the error that closes the turn: it is `tool_use_limit_reached_error`, and its message opens with the words `This turn stopped because 5 model responses`.